The product manager of a contract-drafting tool asks a developer to pay for whatever makes Claude API responses quicker. The developer finds fast mode, the `speed` field on a request that runs the same model with faster output for more money, and is tempted to enable it everywhere.

Three questions come first, each answered from the current fast mode documentation. What does it speed up? That must match the wait that users complain about, whether the first token or the finished draft. What does the price multiplier apply to? That determines the real added cost for this mix of prompts and drafts. What can it not be combined with? The tool's existing request features need comparing against that list.

After those checks, the developer measures fast mode on the tool's own drafting workload, since seconds depend on the model, workload, traffic load, time of day and network.